An open text field in a structured outputs schema is not a limit for the purpose of making a Claude offering non-promptable, a classification that requires limits enforced by the product. Structured outputs serve as a guardrail when Claude returns values that your code looks up, such as product IDs. A schema field that accepts any text doesn't do that job, so it can't be counted among the offering's limits on output.